**GitHub Actions and Personal Access Tokens for organization publishing**

GitHub Actions and a Personal Access Token are the two paths an organization Owner can use to publish a server under `io.github.<orgname>/*` on the official Model Context Protocol (MCP) Registry, currently in preview. GitHub Actions publishes via OIDC and is unaffected by the limitation that keeps the interactive device flow from reaching organization namespaces. A Personal Access Token must be able to read the organization role and is passed to the `mcp-publisher` CLI tool:

```bash
mcp-publisher login github --token <YOUR_TOKEN>
```